**No TRES settings change without the user's confirmation**

A TRES Finance setting is supposed to change only once the user has agreed to it. Claude is instructed to first present a table whose columns are Setting, Current Value and New Value, then ask "Shall I apply these changes to **{orgName}**?" and wait for confirmation. Once the mutation (the GraphQL write) has run, the confirmed result from its response is to be shown. This applies to any mutation under the rule "Mutations Require Explicit Approval" in the `tres-settings-management` skill of the TRES Finance plugin for Claude Code.